In the TRES Finance Asset Fiat Values report (`DAILY_ASSET_PRICING`), the Price Source column flags overrides: a value of "manual" means the price was user-overridden. The tres-report-advisor catalog in the TRES Finance plugin for Claude Code gives four uses for the report. It serves to verify pricing against external sources, to investigate fiat value discrepancies, to provide audit evidence of the exact pricing used, and to compare prices across platforms.